**A document I can open is missing from Claude's search results (Enterprise)**

On an Enterprise plan, a document can be absent from Claude's Microsoft 365 connector results even though you have access to it through your work or school account. One possible cause is a decision by your organization about which labeled content Claude may use. When the organization blocks the Microsoft Purview sensitivity label applied to that document, the block can exclude the document from what Claude's searches return.